Cache misses and input charges for old reasoning can follow one edit to a Claude Messages API request. Suppose an application lets Claude Haiku 5.5 think during the opening turns and then turns thinking off for routine follow-ups. Messages that were cached now miss, while the thinking blocks retained from those opening turns still count as billed input. The edit responsible is the new value of `thinking.type`. Make it only after a turn has finished, not while a tool loop is still running.